A regional sales director at a packaging company spends her mornings copying account details out of Salesforce and pasting them into Claude to draft summaries, then copying the results back. She wonders whether the two tools can simply work together.

Salesforce in Claude is meant for this. It is a plugin, built by Salesforce, that brings an organization's Salesforce data and workflows into Claude. Setup happens at the organization level: a Salesforce admin requests access, and a Primary Owner or Owner of the Claude organization enables the plugin before members can turn it on. The plugin is in beta on all paid Claude plans, for organizations that Salesforce approves through its beta sign-up, and it currently works in chat and in Claude Cowork on web and desktop.